**Paying to read cookie banners**

A grant-finding assistant for small theatres opens foundation websites to pull out deadlines and eligibility notes. Looking at the transcripts, its developer sees that the useful text is a few lines, surrounded by donation appeals, navigation links and newsletter prompts. He has started writing per-site stripping rules, which break whenever a layout changes.

Claude's web fetch tool, which retrieves web pages for the model on the Claude API, offers dynamic filtering for this. It keeps boilerplate from fetched pages out of the context, so fewer input tokens are spent on each page.

It belongs to a broader input-token principle called progressive disclosure: send the model what the task needs. As with any such trim, run the assistant's eval afterwards, because smaller input does not automatically mean a cheaper completed task.